Giving a customer access to Claude Fable models or Claude Opus 5.6 through Amazon Bedrock takes an account-level step first when that customer doesn't use Enterprise Frontier Safeguards (EFS), the feature that keeps retained prompts and responses in customer-controlled storage. Creating the customer's user profile isn't enough for these models. The company serving them must also prepare its own AWS account, and it must do so in each Region where it works. The setting involved is the account's retention mode, and the value is `aws_review`:

```bash
aws bedrock put-account-data-retention --mode aws_review --region us-east-1
```